The MyChatBot connector for Claude, used to run a business's AI sales agent from a chat, includes tools whose names begin with get or list. The get tools include `get_chat`, `get_chat_messages`, `get_client`, `get_follow_up`, `get_integration`, `get_order_stats` and `get_usage_summary`. The list tools are `list_assistants`, `list_channels`, `list_chats` and `list_clients`.